An application that wants declined prompts retried on a different model doesn't need a hand-written retry branch. A decline shows up as `stop_reason: "refusal"`, and the Anthropic SDK includes an interceptor that reacts to it by resending the request to a fallback model automatically: the refusal-fallback middleware. Three conditions shape what you get. You must register it, because it runs only when registered. The request must go through the beta Messages client, `client.beta.messages` in Python and TypeScript. Streaming calls may still deliver the refusal to you without any resend.